A buyer at a small machine shop has three plating bids back, priced at 50 and at 200 pieces, and wants to know which one to take. She would like a clear opinion, but the purchase is her responsibility. The supplier-quote-request skill in the Claude for Manufacturing plugin (in the GitHub repository anthropics/claude-plugins-official) covers this at step 13 under the rule "Recommend, never award". The skill tells Claude to recommend one bid per quantity break, meaning each order size the suppliers were asked to price, or one bid overall. The recommendation comes with its reasons and with what argues against it. The choice stays with the buyer: Claude's reply ends with a question about the next step, and a selection is recorded only when she says she is going with a bid.